Trimming or renaming files won't help every design system that fails to move from standalone Claude Design to Claude. If Design systems is turned off for the organization, or the design system owner's role lacks design systems, the obstacle lies in organization settings. The move is repeated once the obstacle is cleared, and the person who must clear it is an Owner of the organization.